Ingrid maintains her company's macOS profiles as text in version control. She wants to write the Amazon Bedrock settings for Claude Desktop on 3P (the third-party inference deployment) by hand and needs to know the minimum. Her draft holds both an API key left over from a pilot and an AWS profile name.

A managed configuration for Bedrock has three parts: `inferenceProvider` set to `bedrock`, a region, and exactly one credential source. She deletes `inferenceBedrockBearerToken` and keeps the named profile. These three keys in her `.mobileconfig` payload cover the rule:

```xml
<key>inferenceProvider</key>
<string>bedrock</string>
<key>inferenceBedrockRegion</key>
<string>us-west-2</string>
<key>inferenceBedrockProfile</key>
<string>claude-desktop</string>
```

Had both credentials stayed, the app would use the first one present in this order: identity provider sign-in, in-app AWS sign-in, named profile, credential helper, bearer token. She still adds the models separately.